A seller at a medical-supplies distributor manages forty accounts in Salesforce. He has renewals approaching and meetings to follow up on, and he wants help that knows his accounts and puts the results back where his team tracks them.

Anthropic's Claude for sales page announced Salesforce in Claude, labeled as a beta. In it, Claude works from a seller's book of business, meaning the accounts that the seller is responsible for. It comes with 37 pre-built skills, and Anthropic describes their range as covering everything from renewal prep to meeting follow-up.

Every action taken in Salesforce in Claude lands back in Salesforce, and it does so under the seller's existing permissions. For this seller, the renewal and follow-up work ends up in Salesforce under the access he already has.